Port 7844 is the port that an MCP tunnel on Claude Platform uses for its outbound connection to the tunnel edge, over TCP/UDP. cloudflared, the connector in the tunnel stack, makes that connection. A firewall that blocks outbound TCP/UDP on 7844 is one of the common reasons a tunnel won't connect, alongside a missing, expired, or miscopied `TUNNEL_TOKEN`. MCP tunnels on Claude Platform are in research preview.